**Uploads finish, open questions are dropped**

When the main code of a Python client for Claude Managed Agents async tools ends, a file upload in a custom tool may be half done and a yes-or-no question may still be on screen. The reference client waits for the upload and exits without waiting for the answer. While it is running, it also queues questions, so that several calls marked `ask` don't prompt the person together. The exit behavior comes from non-daemon tool threads and `daemon=True` approval threads; the queuing comes from `approval_lock`.

```python
with approval_lock:  # threading.Lock(), shared by the daemon=True threads
    result = "allow" if approve(call) else "deny"  # approve() is your function
```